**Cloud sessions, Remote Control, and cloud scheduled tasks with Claude for Government**

Cloud sessions, Remote Control, and cloud scheduled tasks are examples of Claude Code features that require a claude.ai account. The Claude Code command-line tool has no access to them when it is connected to Claude for Government, where users sign in through the agency's gateway with their Claude for Government accounts. The restriction covers every Claude Code feature that needs a claude.ai account, and these three are only examples. Claude Code is in early access in Claude for Government.